Half of a replacement can succeed and the other half fail: the old vault is deleted, each credential in it becomes unusable for good, and the request for a new vault is rejected, which can happen with any key. This risk exists in `limited` cloud sandboxes in the Claude Managed Agents beta, where the session's organization's key may read, archive or delete vaults and vault credentials. Run the removal and the creation from your servers, CI or own machine instead. With another organization's key, reads and archives return 403, staged from December 14, 2026.